The Python SDK method `client.beta.sessions.create` completes a GitHub setup in Claude Managed Agents that `client.beta.agents.create` begins. The agent, created first, declares the GitHub MCP server and its tools and holds no authentication. The session then refers to that agent by `agent.id`, names an environment (the reusable template for the container), attaches the vault with the GitHub MCP OAuth credential, and mounts the repository.

```python
import os

agent = client.beta.agents.create(
    name="GitHub Agent",
    model="claude-opus-5-6",
    mcp_servers=[{
        "type": "url",
        "name": "github",
        "url": "https://api.githubcopilot.com/mcp/",
    }],
    tools=[{"type": "mcp_toolset", "mcp_server_name": "github"}],
)

session = client.beta.sessions.create(
    agent=agent.id,
    environment_id=env_id,
    vault_ids=[vault_id],
    resources=[{
        "type": "github_repository",
        "url": "https://github.com/owner/repo",
        "authorization_token": os.environ["GITHUB_TOKEN"],
    }],
)
```

Here `env_id` and `vault_id` are the IDs of an existing environment and vault.